**Which servers the Java MCP quickstart client can reach**

Whether the Java example client for the Model Context Protocol (MCP) can talk to a given server depends on the protocol versions that the server accepts. Servers restricted to 2026-07-28 do not work with it, while servers that accept the earlier version it speaks do work. The limit follows from the MCP Java SDK, whose latest stable release supports that earlier revision. A developer choosing a server for the Java client should therefore check that it accepts protocol version 2025-11-25.